Going through every item of a paginated Claude API list from Go doesn't require requesting pages by hand. The Anthropic Go SDK can load further pages automatically while the code loops over single items, and the methods that do this are named `.ListAutoPaging()`. The loop below collects the IDs of all message batches and then inspects `iter.Err()` for an error:

```go
iter := client.Messages.Batches.ListAutoPaging(context.TODO(), anthropic.MessageBatchListParams{
	Limit: anthropic.Int(20),
})
var ids []string
for iter.Next() {
	batch := iter.Current()
	ids = append(ids, batch.ID)
}
if err := iter.Err(); err != nil {
	panic(err.Error())
}
```